`anthropic-efs-${RoleDigest}-media-erasure` is the IAM role behind Anthropic's media purge on a customer-held Enterprise Frontier Safeguards (EFS) S3 bucket, with RoleDigest standing for the stack's 20-character role-name value. The CloudFormation template lets it list versions with `s3:ListBucketVersions` and permanently delete them with `s3:DeleteObjectVersion`, only under `media/` and `safeguards-data/media/`. It has no other permission.

```yaml
- Sid: HardDeleteMediaVersions
  Effect: Allow
  Action: s3:DeleteObjectVersion
  Resource:
    - Fn::Sub: "${RetentionBucket.Arn}/media/*"
    - Fn::Sub: "${RetentionBucket.Arn}/safeguards-data/media/*"
```